A university grants office has an agent on the Claude API that releases funds after a dean signs off. The sign-off is an async tool call, so Claude keeps working while it runs. The first version gave the release tool an `approved` argument that Claude filled in, and logged that value as the approval.

That design lets the conversation approve itself. The application should refuse the risky call until its own records show that the approval or check passed. Those records must be filled from the approver or the checking system itself, not from anything Claude sends or from text that a tool passes on. In Python, the function behind the tool can open with this check:

```python
if grant_id not in approved_grants:  # filled only by the dean's sign-off system
    return {"status": "failed", "content": "No approval on record. Nothing was released."}
```